**Which compatibility docs to follow for Zoom's React Native Meeting SDK wrapper**

For version alignment, an app built on Zoom's React Native Meeting SDK wrapper should follow the Meeting SDK package/version compatibility docs. The question arises because React Native documentation pages, as crawled, describe the wrapper as based on the version of the native Video SDK. That phrasing is probably a wording problem in the docs, in the judgment of the "Deprecated and Contradictions Notes", a file in the Meeting SDK skill of the partner-built Zoom plugin for Claude (anthropics/knowledge-work-plugins on GitHub).